**Anatomy of a browser member error result**

An error result answers a failed call to a member tool (such as `left_click`) of the Claude API's browser use tool, `browser_toolset_20260801`. It sets `is_error: true`, explains the failure in text, and echoes `"toolset_name": "browser"`. It has no `browser_state` block, the structure that reports open tabs, because the API rejects that block on error results.

```json
{
  "type": "tool_result",
  "tool_use_id": "toolu_01LeUTyqkhRxBFq1QTG3pkwN",
  "toolset_name": "browser",
  "is_error": true,
  "content": "Error: Navigation to https://example.com/status timed out after 30 seconds. The page may be unavailable."
}
```